**Which PIN a Zoom Cobrowse agent should use**

A support agent joins a Zoom Cobrowse session with a PIN that the customer reads off the page and passes along. According to the Zoom plugin for Claude's Cobrowse SDK get-started guide, the authoritative value comes from the customer SDK, not from provisional backend or session placeholders. The example page shows it with the words "Share this with your support agent". The value is `payload.pincode`, delivered by the session event `pincode_updated`.

```javascript
session.on("pincode_updated", (payload) => {
  document.getElementById("pin-display").innerHTML =
    `<p><strong>Your PIN:</strong> ${payload.pincode}</p>
     <p>Share this with your support agent</p>`;
});
```